**The `Worktree kept` messages in Claude Code**

Three Claude Code messages report that a worktree was kept, and each gives a different reason:

- `Worktree kept: a <kind> is still running`
- `Worktree kept: teammates that started there`
- `Worktree kept: this session doesn't own it`

The same action works for all three. To leave the worktree now, ask Claude to exit it without removing it. The worktree stays in place, and you are out of it right away.